**The PM adjustment step without a connector**

In Claude for Manufacturing, the `breakdown-diagnosis` skill includes a step that drafts a change to the PM (preventive maintenance) interval so a failure stops recurring. When no connector to a CMMS (computerized maintenance management system) is live, this PM adjustment step degrades to a recommendation that first asks what the current interval is. The step is not removed: it stays in the skill whether a connector is present or not.